Agents may run the same command again, so a script in an Agent Skill's `scripts/` directory should hold up when it is retried. Take a script that creates a resource. If it follows "create and fail on duplicate," the repeated call fails; if it follows "create if not exists," the safer pattern, the repeated call leaves the existing resource in place. The name for this quality is idempotency.